**How are commas and spaces handled in a TRES Finance ledger URL? I've seen both encoded and raw commas and I can't tell which is right.**

Both can be right, depending on what the comma does. The `tres-ledger-link` skill in the TRES Finance plugin for Claude Code URL-encodes every value, so a space becomes `%20` and `Custom date` is written as `Custom%20date`. A comma that belongs inside a single value is encoded as well. A comma that separates distinct items of a multi-select array filter stays literal, because it is the delimiter:

```
?platforms=ethereum,bsc
```

In that example the raw comma tells the TRES Finance dashboard that `ethereum` and `bsc` are two separate platforms.